A deputy general counsel is reviewing a joint development deal where one sentence about improvements could favor either party. She wants an analysis that shows her the ambiguity and leaves the choice to her.

That is how the `ip-clause-review` skill in the `ip-legal` plugin of Anthropic's claude-for-legal repository instructs Claude to work. For each IP clause, Claude writes a block giving what it says in plain English, what's market for that agreement type, side and jurisdiction, a risk level, why it matters, a proposed redline if needed, and a decision call. The template for the last field reads:

```markdown
**Decision call:** [If uncertain whether the clause achieves the intended IP
allocation, flag for attorney review and state the factors cutting both
ways. Do not silently decide a subjective allocation question.]
```

For her improvements sentence, the block would flag it and set out the factors on each side.